**Budgeting for an agent that explains itself**

An agency's Claude Opus 5.6 coding agent upgrades clients' e-commerce plugins, and account managers want it to announce what it will do before touching code. The agency bills fixed fees, so the lead developer needs two answers: does prompting for this work, and what does it add?

The system prompt text is:

```text
Before you start, tell the user in a sentence or two what you plan to do. While you work, give the user a short update alongside your next tool call whenever you start a major new part of the work, change your plan, or launch something slow.
```

In Anthropic's testing, Claude Opus 5.6 with this text reliably shared its plan before calling tools. It also used about 10 percent more output tokens. That figure covers output tokens, so the developer should apply it to the output side of the estimate.